**Setting up OpenTelemetry SDK tracing for Claude Platform**

*Want OpenTelemetry traces via the Claude SDK. What's involved?*

That is SDK tracing, one of the two forms of OpenTelemetry support on Claude Platform (the other is API tracing). Setup has two parts. You run an install command, which is specific to your programming language, so use the one given for the SDK language you work in. You also set up a tracer provider. Configuration then happens in two places: SDK options and environment variables. If traces don't behave as you expect, check both the options and the environment. The SDK tracing page under OpenTelemetry on platform.claude.com gives the install commands, the tracer provider setup, and the names of the options and variables.